Continuous reflection on AI practice is treated as crucial in Claude Academy's AI Fluency for Students course. Regular reflection, the course says, ensures continued growth and alignment with a person's values. Lesson 5 suggests questions learners can ask themselves, such as "Is this helping me grow?", "Am I developing needed skills?" and "Am I being honest about AI's role?"